You can't widen access to an unreleased Linked billing app (a Claude Platform OAuth beta feature) by flipping an option. As long as the app isn't live, the people you named as test users are the only ones allowed to link an organization. Linking opens to every eligible customer once the status reaches **Active**. The setting that reflects this is **Who can link**, which stays locked at **Test users only** until the app is live.